The `is_error` and `content` fields of a custom tool result work together to cancel a call in Claude Managed Agents (beta). This applies to an allowed custom tool call that a dynamic workflow run's thread made and that still waits on the client after a `user.interrupt`. The client sends a result for the call with `is_error` set to `true`, and places a text in `content` that says why, such as "Cancelled: the user interrupted the session." Calls that ask for confirmation are handled differently, by denying them.